**Q: If Canva's thumbnail links expire, how is Claude supposed to show a business owner the designs?**

Anthropic's small-business plugin covers this in its social-content-engine skill, which tells Claude never to re-embed `design.canva.ai` URLs, the short-lived thumbnail links in Canva's autofill response. Claude has two main alternatives. It can let the native Cowork carousel render the tool result automatically, or it can export each design via `POST /exports` and embed the permanent export URL. As a final fallback, it links to the design's permanent edit URL, which has this form:

```
https://www.canva.com/d/{design_id}
```